### Which fields show what compaction saved?

*Want a "tokens saved by summarizing" figure for a compacted Claude conversation. Python SDK. Where do the numbers come from?*

Call the beta token counter with the threshold compaction header and edit, then compare two fields:

```python
count_response = client.beta.messages.count_tokens(
    betas=["compact-2026-01-12"],
    model="claude-opus-5-6",
    messages=messages,
    context_management={"edits": [{"type": "compact_20260112"}]},
)
print(count_response.input_tokens)
print(count_response.context_management.original_input_tokens)
```

`input_tokens` is the current count, with the `compaction` blocks already in `messages` applied. `context_management.original_input_tokens` is the original count. Keep in mind that this endpoint only applies summaries that already exist in the prompt. It won't create a new one, so it can't preview the effect of a compaction that hasn't happened yet.